**Why notes and tool calls do not match one to one**

Counting the notes in a Claude Mythos 5.2 agent transcript can give a lower number than counting its tool calls, and the gap varies between runs. Turning effort up leads the model to write fewer notes. So does a long series of consecutive tool calls. The notes in question are progress updates, the between-call messages that supported models return as `thinking` blocks under a beta feature of the Claude API, and how often they appear shifts with effort and chain length.